Can a monitoring role on Claude Platform on AWS look up a message batch by ID without gaining access to its output? The IAM actions do not separate those two reads. The metadata route `GET /v1/messages/batches/{id}` and the results route `GET /v1/messages/batches/{id}/results` are authorized by one action, so whoever may read the metadata may also download the results. That shared action is `GetBatchInference`, under the service prefix `aws-external-anthropic`.